**What `clear_tool_uses_20250919` no longer tells the model**

`clear_tool_uses_20250919` belongs to context editing, and its job is to clear old tool results from a conversation. Claude 5.5 and earlier models are warned before the clearing happens. Claude Sonnet 5.6 receives no such warning, and it might fetch the cleared results a second time. A further risk is shared by Claude Sonnet 5.5 and Claude Sonnet 5.6: either model can make up values that were cleared. Verify that the agent retains whichever results it still needs.